**Advice the client could not read, but the agent reported using**

A client watching a Managed Agents (beta) event stream saw no advice text when the working model consulted its advisor, because the delivery was redacted. The run went on normally: the working model (`claude-sonnet-5-5` was the notebook's default) listed changes to its refunds API design that it credited to the advisor, such as treating idempotency as a stored resource, and it stopped with `stop_reason=end_turn`. There had been a single consultation, on a thread reporting `claude-opus-5`. This was the run recorded in the Claude Cookbook advisor example published July 23, 2026.